An instructor is preparing a workshop in which students build a weather server in C# that Claude for Desktop can call. Some students bring Macs, others run Linux or Windows, and she expects to write separate setup handouts for each.

One handout is enough. The C# project for the Model Context Protocol (MCP) quickstart weather server is created with the same commands on macOS/Linux and Windows, once the .NET 10 SDK or higher is installed:

```bash
mkdir weather
cd weather
dotnet new console
```

The first two commands create and enter a directory, and `dotnet new console` initializes a new C# project in it. Students can then open the project in their favorite IDE, such as Visual Studio or Rider. Anyone who prefers not to use the command line can instead create the C# application with the Visual Studio project wizard.